A member of a Claude Enterprise organization searches for content added on a particular day and finds nothing. One thing to check is whether that was the day the organization added its own encryption key. Anything added on that date might not appear in search until its next update. This is a known effect of setting up a customer-managed encryption key (CMEK), the arrangement in which covered data is encrypted with your key.